While writing a short explainer for a community newsletter, a volunteer editor named Oyelaran got stuck on the phrase "valid legal process." Readers had asked what kind of paperwork a government would actually need before Anthropic would release information about someone using Claude.

Anthropic's policy on government requests offers two examples: a validly issued subpoena and a validly issued warrant. Anthropic gives these as illustrations of the valid legal process it requires before disclosing information about customers or end users, so they are examples rather than a complete list. The word "validly" matters, because Anthropic evaluates each request to confirm it is legally valid. The policy also allows disclosure without that process in an emergency that Anthropic believes may result in imminent physical harm or death, when providing the information without delay may avert it. Oyelaran used the subpoena and warrant examples in the explainer.